**Question:** Valuecase App: which tools create a space, retire it, or add people?

**Answer:** Five tools in the Valuecase App's Claude marketplace listing cover that ground:

```
create_space
create_page
create_block
archive_space
add_space_stakeholder
```

Going by their names, the first three create a space, a page, and a block. `archive_space` archives a space, and `add_space_stakeholder` adds a stakeholder to one. Spaces here are the digital sales rooms and onboarding spaces in a Valuecase workspace, which Claude reaches through Valuecase MCP, the app's connection between Claude and that workspace.